**A pricing warning at startup**

After adding a new model deployment, Beatriz sees a pricing warning when her Claude apps gateway boots, and another the first time someone uses that deployment. Developers can still work, so she nearly ignores it.

The warning means the gateway's usage meter, which adds each request's cost to the spend-limit counters, couldn't place the model ID. It then applies the unknown-model tier of $5 per million input tokens and $25 per million output tokens, so an unrecognized ID is never free. The gateway warns at boot and once per ID at runtime.

This tier is the last step in the meter's order. Beatriz can get an earlier step to apply by adding a matching `pricing.overrides` row (v2.1.227 or later), or, when the upstream string carries no model name, by mapping a `models[].id` to it (v2.1.218 or later).